**Does a BAA make a PHI-processing organization eligible for EFS?**

*We process protected health information, but we have a Business Associate Agreement with Anthropic. I assumed that clears us for Enterprise Frontier Safeguards once we accept the terms.*

It doesn't. On Claude Platform, accepting the terms for Enterprise Frontier Safeguards (EFS, in beta) grants access only to organizations that don't process protected health information (PHI). A Business Associate Agreement (BAA) with Anthropic leaves that rule as it is.

Moving to a cloud provider may not help either. With a BAA, EFS is not currently available on Claude Models on Google Cloud (Google managed) or on Amazon Bedrock.